After inheriting a long script from a departed contractor, Felix noticed that some of what it returns to Claude Code seems to vanish. The script prints valid JSON with several fields, no error shows up, and he has been removing fields one by one to guess which are dead.

Claude Code can tell him directly. The script is a hook, a shell command that runs at a specific lifecycle point, and Claude Code silently ignores hook fields placed at the wrong level. To see which ones it ignored, Felix starts a debug session:

```bash
claude --debug
```

He then searches the debug log for:

```text
Hook JSON output had unrecognized keys
```

Two fields to watch for are `permissionDecision` and `additionalContext`. Both belong inside `hookSpecificOutput`. At the top level they still parse as JSON, so no error is reported, but they have no effect.